**Finding out why a Linux policy was ignored**

Anders handles tickets for a shipping company's Linux fleet. A managed settings file for Claude Desktop on third-party (3P) isn't being applied on one machine, and he has been changing permissions by trial and error.

The app writes down the reason. When it rejects `/etc/claude-desktop/managed-settings.json` for failing its ownership and permission checks, the cause goes to `main.log` in the app's logs directory. That directory is `~/.config/Claude/logs/`, or `~/.config/Claude-3p/logs/` once the app is running in 3P mode. Anders should open the log in the directory that matches the machine's state and search for `managed-settings.json`.

The same `main.log` names any key that fails schema validation, so it also helps when a single key is at fault. After fixing a rejected file, he relaunches the app, because local settings stay disabled until then.